**Can I start the EFS platform application on Amazon Bedrock tonight and post the portal link in our team channel for someone to open tomorrow?**

No on both counts. The link has to be opened within an hour, and it should be handled as a secret. Wait until you're ready to continue, make sure outbound identity federation is on, then begin the Enterprise Frontier Safeguards (EFS) platform application:

```bash
aws bedrock start-trusted-access-program-account-application \
  --program-identifier anthropic-efs-platform \
  --region us-east-1
```

Take the `applicationToken` value from the response and put it into this URL, which opens the Verification Portal:

```text
https://portal.anthropic.com/partner-login/aws#applicationToken=<application token>
```